`allowed_hosts`, `allow_package_managers` and `allow_mcp_servers` are the fields that open network access in a Claude Managed Agents (beta) cloud environment with `limited` networking. Python uses these names, and four SDKs spell them differently.

| Field | Java | PHP | C# | Go |
| --- | --- | --- | --- | --- |
| `allowed_hosts` | `allowedHosts` | `allowedHosts` | `AllowedHosts` | `AllowedHosts` |
| `allow_package_managers` | `allowPackageManagers` | `allowPackageManagers` | `AllowPackageManagers` | `AllowPackageManagers` |
| `allow_mcp_servers` | `allowMcpServers` | `allowMCPServers` | `AllowMcpServers` | `AllowMCPServers` |